Seven of the ten official SDKs for building Model Context Protocol (MCP) servers and clients share the same classification. A developer working in Swift, Ruby, Rust, Go, C#, Python or TypeScript uses an SDK that the 2026-07-28 MCP documentation labels Tier 1. The label comes from MCP's tier system, which sorts the official SDKs by how complete their features are, their protocol support and the commitment to maintaining them.